`cma-values.yaml` holds your settings for the `cma-sandboxes` Helm chart, which runs Claude Managed Agents (beta) sandboxes on Kubernetes. The install fails without three settings:

```yaml
platform: gke             # or eks, or generic for any other cluster
egress:
  clusterCIDRs:
    - 203.0.113.10/32     # your cluster's Kubernetes API endpoint
  cmaServer:
    public: true          # the Claude API has a public address
```

`egress.clusterCIDRs` lists addresses that sandboxes must not reach, beyond the private ranges that the chart already blocks. The chart's install guide says when `egress.clusterIsPrivate: true` replaces that list.